**client.messages.create() with a Files API file ID**

In the Anthropic Python SDK, `client.messages.create()` can ask about a file stored in the Files API, the Claude API's file storage. The user content is a list holding a document block, which carries the file ID returned at upload, and a text block with the question. Wrapped in a function, it reuses one `file_id` for every question:

```python
def ask(question):
    content = [
        {"type": "document", "source": {"type": "file", "file_id": file_id}},
        {"type": "text", "text": question},
    ]
    return client.messages.create(
        model="claude-opus-5-5",
        max_tokens=4096,
        messages=[{"role": "user", "content": content}],
    )
```

Here `client` is `anthropic.Anthropic()`. The file counts as input tokens on each call.